**Q: My understanding is that disabling Anthropic Human Review takes a workspace out of Anthropic's misuse checks altogether. Correct?**

That's not how it works. The setting controls only whether Anthropic's small team of approved reviewers can look at what the monitoring finds. The automated safety monitoring itself, which checks prompts and responses for misuse with no person seeing the content, keeps running.

On Claude Platform, that monitoring covers every workspace that uses Anthropic-managed storage and every workspace that uses Enterprise Frontier Safeguards, even though the latter always have Anthropic Human Review off. The exception is workspaces on Legacy Zero Data Retention (ZDR): the automated safety monitoring systems don't check those.